A developer tracing tool calls sees a seventh-grade teacher supply a state standard code and wants to know which call should come first when Claude looks for the earlier standard that the lesson builds on.

The math reference of the `k12-lesson-differentiation` skill, in Anthropic's k12-teacher-skills repository, names it: `find_standards_progression_from_standard`, called with the teacher's standard code. This is a lookup in the Learning Commons Knowledge Graph (KG), and it is the first step of the skill's fallback chain for finding a prerequisite. If the KG returns a predecessor standard for the teacher's framework, Claude is to use it verbatim, and the chain stops there. The reference calls this the preferred path regardless of whether the framework is CCSS (Common Core), TEKS (used in Texas) or another state system. The Common Core proxy and the plain-language description come into play only when this lookup yields no result.